Dana manages a small architecture studio on a Claude Team plan. Twelve days into the billing period she hires two junior designers and wants to give them access. She assumes the extra cost will wait until the next invoice, so she has set nothing aside for it.

The Claude Team plan handles this differently. When an organization adds members or upgrades seats partway through a billing period, it is charged immediately. The amount is prorated, meaning that it covers only the remainder of the period and not the full period. Dana should expect a charge when she adds the two designers, sized to the time that is left. An immediate prorated charge would also apply if she later upgraded an existing Standard seat to a Premium seat. Pricing, currency, and tax handling vary by region, and claude.ai/upgrade shows current pricing for her location.